**Q: When does the judge in `/math-proof:siege` throw out its goal for another one, and what happens to work already proved?**

The math-proof siege skill tells the judge to replace the goal if it turns out false, ill-posed or already known. It must also replace a goal that is narrower than, or different from, the claim the problem itself poses. The posed claim then becomes the goal even if the narrower one was already PROVED, because on a problem that fixes its claim the run's verdict is about that claim.

Replacement takes up to three ledger lines. The judge writes a RETRACT line for the old `[GOAL]` entry. If that goal was PROVED and the proof stands, the result is re-entered as an ordinary untagged PROVED line. Then the new goal is written.